**Q: Reviewing a teammate's setup script for Claude Code. It has `claude plugins` in one place and `claude plugin remove` in another. Those are typos I should flag, right?**

Leave them; both look wrong but work. In the Claude Code CLI, `claude plugins` is an alias of `claude plugin`, so the plural and singular name the same command. Likewise, `claude plugin remove` is an alias of `claude plugin uninstall`.

Don't extend that to other plausible-looking spellings, though. `claude plugin add <source>`, for instance, doesn't exist and fails with `error: unknown command 'add'`, so that one would deserve a review comment.